Code w/ Claude 2026 San Francisco included a session titled "How to build and maintain production prompts through model and architecture migration." The session's recording is listed on claude.com at the page https://claude.com/code-with-claude/session/sf-the-prompting-playbook, whose address ends in "sf-the-prompting-playbook". The claude.com listing describes the event's recorded material as keynotes, demos and conversations with the teams behind Claude, recorded in San Francisco and ready to replay.